From a shell inside the cluster, a vending-machine operator's developer can call the restocking server without trouble, and she is tempted to mark the Claude integration as done. That call never left the cluster, so the route Claude will take remains untested.

For an MCP tunnel on Claude Platform (research preview) installed with the Anthropic Helm chart, the end-to-end check starts on Anthropic's side. She uses the tunneled URL, `https://<route>.<your-tunnel-domain>/<path>`, in a Managed Agent session or a Messages API request. The route is a key from `gateway.config.routes`, and the path is the one her MCP server serves at.

Should that attempt fail, two containers in the tunnel's Deployment have logs to read: the proxy, and cloudflared, which connects to the tunnel edge.

```bash
kubectl -n mcp-tunnel logs deploy/mcp-tunnel -c mcp-proxy
kubectl -n mcp-tunnel logs deploy/mcp-tunnel -c cloudflared
```